**The revoke went through on our leaked Claude Enterprise MCP tunnel connect token. I always let connections drain before the next step. Same here?**

No, skip the wait. Once the Owner has revoked the token, move straight to checking the tunnel's certificates and tokens, without waiting for the connect token's open connections to end. The branch to watch for is failure: if the revoke fails twice, switch to responding to a compromised MCP tunnel. In your case the revoke succeeded, so the engineer who runs the tunnel stack lists the certificate authorities that should be there, and the Owner compares that list with the tunnel's page.